**`/ship` can review even where no watch can start**

`/ship` is the Claude Code command that opens a pull request, has Claude review the change, and then starts a watch, meaning Claude's ongoing work on that pull request. In some situations no watch can start, although `/ship` can still review your change. On native Windows, this happens when Git for Windows is missing or when Claude Code is older than v2.1.339. On GitHub, it happens when someone else opened the pull request.